Main-branch deploy jobs in GitHub Actions can be given a Claude Platform identity once the organization has a GitHub Actions federation issuer, a service account and a workspace. The remaining step is a Workload Identity Federation (WIF) rule that accepts JWTs whose subject begins with `repo:my-org/my-repo:ref:refs/heads/main` and whose `repository_owner` claim is `my-org`. In the Anthropic Python SDK, with an `org:admin` OAuth token, that rule comes from `client.organization.federation.rules.create()`:

```python
client = anthropic.Anthropic()

rule = client.organization.federation.rules.create(
    name="gha-deploy",
    issuer_id="fdis_...",
    match={
        "subject_prefix": "repo:my-org/my-repo:ref:refs/heads/main",
        "claims": {"repository_owner": "my-org"},
    },
    target={"type": "service_account", "service_account_id": "svac_..."},
    workspace_id="wrkspc_...",
    oauth_scope="workspace:developer",
    token_lifetime_seconds=600,
)

print(f"name: {rule.name}")
```